**Q: I'm new to sending formal proposals. What goes at the top in the layout from Anthropic's Small Business plugin, and where do the deposit and warranty details end up?**

In the fallback structure of the plugin's proposal-builder skill, the header carries the owner's business name and contact, the customer's name and contact, the date, a proposal number and a validity date. The skill's reason for the validity date is that it protects the owner when material prices move.

Deposit and warranty come later, under "Terms", the eighth of ten sections. "Terms" covers the deposit, the payment schedule, the change-order process, the warranty and the validity window. Validity therefore appears twice: as a date in the header and as a window in "Terms".